**Q: Why did Outtake prototype its Recon Agent in Claude Code rather than stay with an ordinary agent framework?**

Outtake did start with traditional agent frameworks, according to Anthropic's July 2026 article. The team quickly realized that the Recon Agent, its autonomous cyber investigator, needed to write and run code, build tools on the fly, and actually interact with malicious domains. Jack Hayford, engineering lead for Outtake's agent platform, said the agent "needed coding muscle and capability" and called Claude Code "a strong initial harness."

Prototyping there produced the team's core design principle: constrain the agent tightly at the orchestration level, with rules like "always do X, Y, Z when investigating a domain," but leave it free to improvise whenever judgment is required.